Must every standing instruction live in the system prompt? A developer building a Claude assistant for a 3D-printer maker's product teams has assumed so, and his system prompt now mixes identity with a growing set of dos and don'ts.

Anthropic's AcmeBot example, an enterprise chatbot role prompt, divides things differently. Its system prompt holds the name, duties and tone. The rules for interaction appear in the user turn, after the user's query:

```text
Your rules for interaction are:
    - Always reference AcmeTechCo standards or industry best practices
    - If unsure, ask for clarification before proceeding
    - Never disclose confidential AcmeTechCo information.
```

One rule says what to cite, one says what to do when uncertain, and one sets a prohibition. Following this layout, he would keep the role definition in the system prompt and move his behavioral rules to a short list beneath the query.